Writing a small HTTP client by hand, Tomasz has the URL ready for removing one saved note from his recipe-planning agent's memory store. He stops at the header list, because he doesn't know which Anthropic-specific headers the call accepts or what values to put in them.

The Delete a Memory endpoint of the Claude API on Amazon Bedrock (beta), `DELETE /anthropic/v1/memory_stores/{memory_store_id}/memories/{memory_id}`, accepts two optional headers. `anthropic-version` is a string, and `anthropic-beta` is an array of AnthropicBeta values. The documented curl example sends both:

```bash
-H 'anthropic-version: 2026-10-21' \
-H 'anthropic-beta: managed-agents-2026-04-01'
```

Tomasz can set the same two values in his client: `2026-10-21` for the version and `managed-agents-2026-04-01` for the beta. Authentication is separate from these headers. The same example signs the request with AWS SigV4 credentials and adds an `x-amz-security-token` header.